Keeping designs on brand across a large team, whoever happens to be making them, is the purpose of an administrative control that restricts everyone to a single approved design system. The admin picks one standard system, approves it, and locks down edits so the work can follow company guidelines. Anthropic provides this admin role for larger teams in Claude Design.